The Messages API of Claude in Amazon Bedrock reaches 27 AWS regions. All 27 offer the Global endpoint type, which routes dynamically across available regions. The "In-region only" mark, meaning direct single-region routing without an inference profile, applies to seven of them: `us-east-1` (N. Virginia), `us-east-2` (Ohio), `us-west-2` (Oregon), `eu-west-1` (Ireland), `eu-north-1` (Stockholm), `ap-northeast-1` (Tokyo), and `ap-southeast-4` (Melbourne).